**Same-run comparison for Claude API latency changes**

A same-run comparison times the current setup and the changed setup of a Claude API workload together. Both versions run in one run, on the same tasks, interleaved with each other. The client doing the timing sees what production sees, and the cache is warm. An earlier number is never used as the baseline, because latency varies with traffic load and time of day.